Sizwe Arslan looks after developer laptops at a fintech company on a Team plan. Engineers installed Claude Code at different times, and management now wants every engineer's activity to appear in the organization's reporting. Sizwe needs to know which installations are too old to count.

The reporting is Claude Code usage analytics, the dashboard that tracks accepted lines of code, suggestion accept rate and activity across the organization. Claude Code version 2.0.28 is the earliest release that supports it, so 2.0.28 is the cutoff Sizwe should use. Anyone on an earlier version should move to the most recent release, which a user can do manually with this command:

```
claude update
```

Owners and Primary Owners on the Team plan then review the results under Analytics > Claude Code.